A maintainer of an open-source library left Claude Code repeating a cleanup instruction and now wants to check which round it is on and what text it keeps receiving.

The ralph-loop plugin keeps that state in `.claude/ralph-loop.local.md`. Its YAML frontmatter has four fields: `iteration` for the current round, `max_iterations` for the cap, `completion_promise` for the text that signals completion, and `started_at` for the start time. The markdown body under the frontmatter is the prompt fed back to Claude on each loop. The sample in the plugin-dev toolkit's plugin-settings skill reads:

```markdown
---
iteration: 1
max_iterations: 10
completion_promise: "All tests passing and build successful"
started_at: "2025-01-15T14:30:00Z"
---

Fix all the linting errors in the project.
Make sure tests pass after each fix.
Document any changes needed in CLAUDE.md.
```

Opening this file answers both of the maintainer's questions.